**Why does my vault credential update return 400?**

*I tried to pause a Claude Managed Agents environment-variable credential by switching off header and body injection. That got a 400. Sending `null` got another one. What's allowed?*

An `environment_variable` credential must keep at least one location enabled in `injection_location`, the object that says whether the secret is substituted into request headers or bodies. A create or update that would disable both returns 400, as this value does:

```json
"injection_location": { "header": false, "body": false }
```

An explicit `null` also returns 400, whether you send it for the whole object or for `header` or `body` alone. Omit the object or field instead. To see what the credential ended up with, read the response, which always returns both fields with their resolved values.